Two days after submitting her request for a new Model Context Protocol (MCP) collaboration group, Aiko has seen no public reaction on Discord and wonders whether it was ignored.

The quiet is consistent with how MCP Working Groups get approved. SEP-1302, an MCP governance proposal created 2025-08-05 and preserved as a Final historical record, has a community moderator review the request and then call a vote in #community-moderators, a private Discord channel. The group is approved if a majority of members vote positively over a 72-hour period, so a vote on Aiko's request could still be open at the two-day mark.

A yes is not permanent, either. The approval can be reversed at any time, for example after more input comes in, and core and lead maintainers can veto the group.